**I assumed the value-creation-plan skill in anthropics/financial-services jumps straight into building the EBITDA bridge. Is that how it starts?**

No, the bridge is the third step. The `value-creation-plan` skill in Anthropic's private-equity plugin follows six steps in order: baseline assessment, value creation levers, EBITDA bridge (the walk from current to target EBITDA), 100-day plan, KPI dashboard and output. It opens with the baseline assessment, which establishes the acquired company's starting point. That step covers current revenue, EBITDA and margins, the organizational structure and capabilities, and key operational metrics by function. It also looks at the management team's strengths and gaps, along with any quick wins already identified during diligence.